An owner with little data experience may need ideas, a formula for a spreadsheet, or an explanation in everyday words of what the business's numbers mean. AI can assist with all three needs. This is the position of Claude Academy's AI Fluency for Small Businesses course, which says that being data-savvy is not required in order to get help from AI.